**Open service or password-protected service**

The operations developer for an online bookstore has two services for Claude to call from a team channel. One is a public status API that anyone can query. The other is an inventory system that demands a key. She is unsure whether both need the same setup.

They don't. In the Claude Tag API (beta, for Claude Enterprise organizations only), a domain entry on a Claude Tag Bundle allows or blocks requests to named hosts. Domain entries suit three jobs: letting Claude call a service that needs no credential, stopping Claude's requests to a host, and auditing which hosts a Bundle allows or blocks.

The status API therefore gets an allow entry. The inventory system needs a key, so she adds a credential instead. Requests that a credential matches need no domain entry, so she adds none for the inventory host.